An OpenTelemetry Collector that you run yourself is the way to get Claude for M365 telemetry into a managed backend. Point the add-in's collector endpoint at it, configure the `cors` block on its OTLP HTTP receiver, and have it forward data to your backend. This collector makes the authenticated call to the backend, so no credential needs to appear in the export headers. That matters because export headers reach every signed-in user's browser.